**Starting the metadata file from a template**

Freelance developer Lucía has been copying another project's listing file and retyping each field for her own plant-care server, which uses the Model Context Protocol (MCP). She keeps leaving in values that belong to the other project.

The MCP Registry (currently in preview) describes each server with a metadata file called `server.json`, and the official `mcp-publisher` CLI can generate a template of it. She runs this in her server's project directory:

```bash
mcp-publisher init
```

The command writes a `server.json` template with some information derived from her project. The result is a starting point, so she opens it and edits the contents as necessary. While editing, she keeps `description` to 100 characters at most and, because her server is an npm package, confirms that `name` matches `mcpName` in `package.json`.